**Can I call my tool "Get Stock Price" or "stocks.lookup"? And do I have to set a type on it?**

Neither name works in the Claude Messages API. A custom tool's `name` is required and must match the pattern `^[a-zA-Z0-9_-]{1,128}$`, which allows letters, digits, underscores and hyphens, from 1 to 128 characters. Spaces and dots fall outside that pattern, so choose something like `get_stock_price`. The name is how the model calls the tool, and it is the value that appears in `tool_use` blocks. As for `type`, custom tools treat it as optional. You can leave it out, set it to `"custom"`, or pass null.